Signing in to the browser console of a self-hosted Claude Managed Agents server over plain HTTP succeeds at just two addresses, `localhost` and `127.0.0.1`. Any other address, such as `cma.example.com`, needs HTTPS. An administrator provides HTTPS by placing a TLS-terminating proxy in front of the server's port 8400.